An IT specialist at a credit union keeps an inventory of everything that staff add to Claude. The HR team has asked to connect Claude to Paycor, and he needs the exact names of the tools that would come with it.

The Paycor WISE Assistant plugin, which connects Claude to Paycor's workforce intelligence experience, provides six tools. Its listing in the Claude marketplace names them in this order:

```
ask_wise
create_wise_upload_ticket
get_wise_file_status
upload_wise_file
upload_wise_workbook
get_wise_workbook_status
```

Every name contains `wise`, as in WISE Assistant, Paycor's AI-powered assistant. Two names begin with `upload_` (`upload_wise_file` and `upload_wise_workbook`), and two begin with `get_` and end in `_status` (`get_wise_file_status` and `get_wise_workbook_status`). The remaining two are `ask_wise` and `create_wise_upload_ticket`. He can copy all six into his inventory under the entry for Paycor WISE Assistant.